Someone who opens a second personal Claude account and hopes to carry their old chats over to it has no supported way to do so, since Anthropic doesn't offer migration from one personal account to another. Downloading the data first doesn't help. The Claude data export provides a copy of conversation and account data, but another personal account can't import it.